# Worked Example: From a Slack Bug Report to a Fix

A tester posts in an engineering channel in Slack that the checkout page fails, and pastes the error message. Three colleagues add details in the thread.

**Step 1: bring Claude into the thread.** The team has Claude Tag, which makes Claude available inside a Slack workspace. Anyone can tag Claude in a thread to get help there. Priya, the developer on call, tags Claude and asks it to take on the fix.

**Step 2: the handoff.** Claude Tag can pass a coding task along straight from a bug report or a feature discussion. Once tagged, Claude can spin up a Claude Code session that draws on the surrounding conversation as context.

**Step 3: the debugging.** Claude Code is an agentic coding tool: it understands the codebase, executes commands and handles development workflows through natural language. Debugging from an error message is one of its core uses, with Claude analyzing the codebase to identify the problem and fix it.

**Step 4: the follow-up work.** Later, Priya opens Claude Code in her terminal, because she would rather stay beside her IDE and existing development tools than move to a separate interface. Claude Code also runs in the IDE and the browser. She describes a small related feature in plain English, and Claude writes the code, runs tests and creates commits. She then gives it three chores of the kind it automates: clearing lint errors, resolving a merge conflict and writing release notes.

A teammate who has never seen the checkout code asks Claude Code how its parts work together, since it also answers questions about unfamiliar codebases.